**A colleague told me to open "Security Center" in claude.ai, but I can't find anything by that name in the sidebar. Where is it, and is it safe to click around in there?**

Look in claude.ai Organization settings for the sidebar item named **Security posture**. Selecting it opens a page whose heading reads **Security Center**, so the two names refer to the same place.

The page lines up your organization's Claude settings against the security controls that Anthropic recommends and shows how they compare. It is a reporting tool: Security posture describes your settings and leaves them as they are. If it shows a setting that falls short of the recommendation, the page won't alter that setting for you.